# Troubleshooting: data handling errors on the Claude API

Two different `400` errors share the type `invalid_request_error`, so read the message to tell them apart.

## 400 that asks for data retention

```json
{
  "type": "error",
  "error": {
    "type": "invalid_request_error",
    "message": "In order to access this model, your organization or workspace must have data retention enabled."
  }
}
```

**Cause:** The request targets a Covered Model, such as Claude Fable 5.2 or Claude Opus 5.6, and your retention configuration falls short. Covered Models need 30-day retention unless the organization qualifies to use them with zero data retention.

**Fix:** With a legacy zero data retention (Legacy ZDR) arrangement, enable 30-day retention for the workspace. Organizations on standard data retention meet the requirement already.

Switching providers doesn't avoid the rule, which holds everywhere Covered Models are offered. Anthropic handles retained data on the Claude API, including Claude Platform on AWS. On Amazon Bedrock and Google Cloud's Agent Platform, the data remains in the cloud provider's environment, and each platform documents its own enablement steps.

## 404 from Claude Mythos 5.2, 5.1, or 5

**Cause:** These models report an unmet retention requirement as a 404 `not_found_error`. Missing access to the model can produce a 404 too.

**Fix:** Have your Anthropic account team confirm access first, and turn on retention afterward.

## 400 that lists refused features

A sample message is "The requested features are not available for HIPAA-configured organizations: code_execution."

**Cause:** The organization has HIPAA readiness enabled, and the request includes a feature that isn't eligible under it.

**Fix:** Drop the named features and resend. If the workload needs them and has no HIPAA readiness requirement, run it in a separate organization.